An application that answers a client tool call and still sees no code execution result in the next Claude API response has not necessarily hit a fault. If the call came from code running in the `code_execution` tool, that code may need more than one round of `tool_result` blocks before it finishes, and its own result block arrives only at completion. This timing belongs to programmatic tool calling, where the running code issues the client tool calls.